**If I do an admin login with the `ant` CLI in one terminal, my other terminals aren't affected, are they?**

They are. Running the sign-in for the Claude Admin API does more than fetch a credential:

```bash
ant auth login --profile admin --admin
```

It also makes `admin` the CLI's active profile, and your other shells use that active profile too. Until you switch back, any client in those shells that relies on the active profile, the `ant` CLI included, can run as an admin.

The reach is wider as well. A usual sign-in works in a single workspace, whereas an admin sign-in can make changes across the whole organization. Run `ant profile list` beforehand and note the profile marked with an asterisk, so you can reactivate it afterward.